Users of a genealogy site interact with Claude in two places. On one screen they upload a scanned letter and press "Transcribe." On another they write questions into a box, behind which sits a long system prompt from the site's developer. He believes the system prompt means he controls the instructions in both.

Claude Platform's first test for whether an offering is promptable asks: can end customers (the developer's own customers) tell Claude what to do in their own words? Typing their own requests makes the instructions open-ended, even with a system prompt added, so the question box gets a yes. Clicking a button, picking an option or supplying content, while only the developer writes the instructions, counts as limited, so the transcriber gets a no. A second test covers the output, and an offering is promptable only when both are open-ended.